The `.claude/hillclimb/<flow-name>/` layout applies only when an eval hill-climbing loop has nothing to build on. This loop iteratively improves a Claude-powered app against a fixed eval. If a prior eval already left a results directory and file layout, those are kept. The requirement that holds under either arrangement concerns the data: each run must yield, per case, the full transcript, `model`, `usage` and the grade dict, and all four must come from the same model call.